Before any prospect is written to Common Room or put in a segment, the seller sees the records, fields and segment involved and must approve. The work runs as dedupe, check fit, save, segment, report. Deduping checks each net-new company by domain through `commonroom_list_objects`. The fit check compares each new result with the seller's criteria and ICP, meaning who the company sells to, and ends in a save or skip recommendation. The report covers saved, already existed, added to segment, skipped and failed. This is the save sequence that the Common Room plugin's prospect skill gives Claude.